The on-call dashboard for a bike-rental support bot shows only "Claude call failed", and the team wants fields worth displaying. The Claude API always returns errors as JSON, so the dashboard can parse the body. A top-level `error` object always has a `type` and a `message`, and the response includes a `request_id` for tracking and debugging:

```json
{
  "type": "error",
  "error": {
    "type": "not_found_error",
    "message": "The requested resource could not be found."
  },
  "request_id": "req_011CSHoEeqs5C35K2UUqR7Fy"
}
```

Three columns follow naturally: `error.type`, `error.message`, and `request_id`. The parser should not reject what it hasn't met before. Under the API versioning policy, the values inside these objects can expand and new `type` values can appear, so a fixed list of types needs a fallback for unknown ones.